File creation, the Claude feature that produces Excel spreadsheets, documents, PowerPoint decks and PDFs, launched on September 9, 2025 as a preview for users on the Max, Team and Enterprise plans. Anthropic said at the time that Pro users would get access in the coming weeks. An editor's note on the announcement adds that its mentions of Max from before October 30, 2026 include what are now the Max and Ultra plans.